**How many languages can a Claude support chatbot hold a conversation in? We get messages in Portuguese, Polish and a long tail of others.**

Over 200, according to Anthropic's customer support agent guide for Claude Platform. The guide lists scalable multilingual support as one of the considerations for choosing Claude over other LLMs.

For a long tail like yours, the practical point is what you can skip. Claude's multilingual capabilities let it engage in those conversations without a separate chatbot for each supported language and without an extensive translation process for each one. So a business that has to serve customers across many languages can use Claude for that work instead of building language-by-language bots or translation workflows.